Before approving a Claude project to process years of archived contracts, an operations manager at a property firm wants a way to judge whether it is worth doing.

Anthropic's August 2026 guide to cost visibility and control in Claude suggests two questions. The first is what the work would have cost without AI, whether in resources, in time, or in never attempting the project at all. The guide says this answer is specific to the business and its needs, and that no vendor can measure it, so the manager has to work it out internally.

The second question is whether the task is hard, requiring judgment and reasoning, or just large, meaning a high volume of straightforward work. According to the guide, this one can be addressed by matching the model to the work.